**Can I use Claude Tag API reads as a health check? My idea is that a model we lose access to would vanish from the channel's settings.**

That check would never fire. The Claude Tag API (beta, Claude Enterprise organizations only) validates `model` and `environment_id` only at the moment you write them. After that, responses keep returning the stored value even if the model or the environment changes. A Slack channel's settings can therefore still name a model that your organization can no longer use with Claude Tag, or an `env_` ID whose environment was archived after it was saved. Read those two fields as a record of what was accepted at write time, and confirm the current state of the model or environment separately.